**Node power-off: effects and order**

A node power-off stops a self-hosted Claude Managed Agents sandbox pod that still shows `Terminating` after its processes were killed. Such a pod's code can still run, without any time limit when the Kubernetes node isn't `Ready`. The side effects reach beyond one session: the node's other pods end, their commands can run again, and all of the node's sessions wait until it's repaired or deleted. If waiting isn't an option, power off the machine first and delete the node only afterward.